Threshold compaction is the Claude Platform feature that has the API summarize older context automatically, inside an ordinary request, when a conversation reaches a token threshold. Its status is beta, and it is offered on select models, not on every Claude model. It is eligible for zero data retention (ZDR), with restrictions applying to Covered Models. On the Messages API it requires the `compact-2026-01-12` beta header.